It is Sunday evening, and Ruth, who maintains a charity's donation site, wants to know whether the stored login behind her morning error report still works. She would prefer not to wait for the next scheduled run to find out. Her setup is the Sentry triage quickstart for Claude Managed Agents from anthropics/claude-quickstarts, which keeps its Sentry tokens in an `mcp_oauth` credential inside an Anthropic vault.

The `ant` CLI can check that credential's health at any time:

```bash
ant beta:vaults:credentials mcp-oauth-validate \
  --vault-id <vault-id> --credential-id <credential-id>
# status: valid | invalid | unknown, with the failing refresh or MCP step
```

The result is one of three statuses, `valid`, `invalid` or `unknown`, together with the refresh or MCP step that failed. Ruth finds the vault ID in `claude-lock.json` under `./vaults/sentry-triage.yaml`, and the credential ID with `ant beta:vaults:credentials list --vault-id <vault-id>`.